Two travel agencies have merged, and an administrative assistant must bring the smaller firm's customer list into the shared system. The file is untidy: names are typed inconsistently, phone numbers come in mixed formats, and many travellers already appear in both databases. She fears ending up with everyone twice.

The shared system is itinovo, a CRM for travel agencies, tour operators and DMCs, and the itinovo CRM plugin in the Claude marketplace has a skill for the job, called import-clients. According to the listing, it imports a list of clients into itinovo from a spreadsheet, a CSV or another CRM's export.

During the import, the skill cleans names, countries and phone numbers. Clients already in itinovo are updated instead of duplicated, which is the behaviour she needs for the travellers known to both agencies.